# Choosing a Name for an Agent Skill

An Agent Skill on Claude Platform packages instructions in a `SKILL.md` file whose frontmatter carries a `name` and a `description`. The `name` field accepts lowercase letters, numbers, and hyphens and nothing else. Within that limit, authors still have to pick a style.

**First choice to consider: the gerund.** A verb ending in -ing states plainly which activity or capability the Skill provides. Names such as `processing-pdfs`, `analyzing-spreadsheets`, `managing-databases`, `testing-code` and `writing-documentation` all follow this form.

**Also acceptable.** Two other styles work if they suit the team better:

| Style | Examples |
|---|---|
| Noun phrase | `pdf-processing`, `spreadsheet-analysis` |
| Action-oriented | `process-pdfs`, `analyze-spreadsheets` |

**Reject these candidates.**

- A vague word such as `helper`, `utils` or `tools`.
- An overly generic word such as `documents`, `data` or `files`.
- Anything built on a reserved word. `anthropic-helper` and `claude-tools` contain `anthropic` and `claude`, which a Skill name cannot include.

**Then apply the decision everywhere.** Whichever style wins, a collection should not mix patterns. A library holding `processing-pdfs` next to `spreadsheet-analysis` is inconsistent even though each name is fine alone; pairing `processing-pdfs` with `analyzing-spreadsheets` fixes it. A uniform pattern makes Skills simpler to mention in documentation and conversation, lets a reader infer a Skill's purpose from its name, helps with organizing and searching many Skills, and keeps the library professional and cohesive.